**Why Claude in Chrome can disappear from Claude Code terminal sessions**

A Claude Code user who enabled Chrome by default may find that a terminal session starts without it, with no warning and no extension install prompt. Running `claude --chrome` gives a clearer signal: for a user who would otherwise be able to use Claude in Chrome, the program quits during startup, and the error mentions `allowClaudeInChromeWithManagedMcp`. These symptoms appear when an administrator has deployed `managed-mcp.json`, the file that fixes which MCP servers load. Blocking the built-in Claude in Chrome server in terminal sessions is that file's default effect.